`/api/history`, the route that replays conversations in the Chat SDK × Claude Managed Agents quickstart, rebuilds the research card instead of loading a saved copy. The card, which closes each research turn with a link to the Console trace, is never stored. It is not an `agent.message`, so the session's event log has no record of it. The route derives it again from what the log does hold: the `agent.tool_use` events and the `processed_at` timestamps for each turn. This keeps the event log as the single source of truth.